**Q: My understanding is that the /alts-brief document puts the position table above the flags. Is that right, and why not lead with the warnings?**

That's right. In Anthropic's Claude for Financial Advisors plugin, the /alts-brief skill orders the alternative-investments brief as Executive Summary first, then the position table, then the flags. Flags are the items needing the advisor's attention, such as cash needed for upcoming capital calls, concentration or stale as-of data. They cite rows in the position table, which is the reason the table belongs above them.

An advisor in a hurry isn't forced to work through the table, though. The skill gives the flags their own heading so that someone short on time can go straight to them.